**Q: When does it make sense to organize Claude Enterprise groups by sensitivity instead of by department?**

That pattern is called tiering by risk. It fits when a regulated function needs at least one control tighter than its parent department has, usually connectors, governance or visibility, and department groups alone can't express that boundary. You create a small number of groups that cut across departments according to how sensitive the work is, and controls attach by sensitivity. The cost is that an everyday control that varies by department has no group shaped for it. Companies that need a risk boundary typically end up with a hybrid instead: department groups plus a dedicated group where the boundary sits.